**Thinking defaults and the optional `thinking` block**

Thinking is enabled by default on `claude-opus-5-6`. A Claude 4.6 or later model whose default is off uses it once the Messages API request includes:

```
thinking: {"type": "adaptive"}
```

Having thinking available doesn't mean it always happens. On a simple question, `claude-opus-5-6` might skip it and return the `text` block alone. The `text` block therefore has no fixed position in `content`, and code should locate it by its `type`.